`approvals_enabled` is an optional boolean on the `claude_code_review_repository_updated` activity in the Compliance API feed (`GET /v1/compliance/activities`). It tells whether Claude Approvals is turned on after the change. Normally it describes the single repository in the activity, but when `repo_name` is "*" it covers all repositories of the GitHub organization. A true value does not override an off saved at another level, whether that level is the repository, its GitHub organization or the whole Claude organization.